**Fixing a refused "thinking off" request by deleting one field**

Sometimes the repair for a Claude API 400 is to send less. On a model with thinking always on, a request with no `thinking` field uses adaptive thinking, while a request carrying `{"type": "disabled"}` in that field fails as an `invalid_request_error`. C# and Go developers should look for `Thinking` in their SDK parameters and leave it unset. The error that calls for this fix opens with `"thinking.type.disabled" is not supported for this model.` and goes on to recommend `"thinking.type.adaptive"`, plus `"output_config.effort"` at `"low"` for minimal thinking.